When a patent claim uses "means for [function]" or another non-structural functional term, its scope under §112(f) is the structure that the specification discloses, plus equivalents. A chart therefore needs a column-and-line citation to that corresponding structure, and Claude is instructed to supply one. A specification that discloses no structure triggers a flag instead. In the `/claim-chart` skill of Anthropic's claude-for-legal repository, such terms are handled as means-plus-function and the flag is `indefinite-112f`.